**Checking in on an agent that is already working**

Suppose a Claude Managed Agents session is already running, and you want to read what the agent has done so far and see its next steps as they happen. You may also need to redirect it with a message, halt it, or rule on a tool call that awaits your decision. All of this is available from a terminal through a single command of the `ant` CLI, version 1.32.0 onward: `ant beta:sessions connect`, given the ID of the existing session.